**Where does Claude Desktop keep its log when it's connected to Claude for Government? I support Mac, Windows, and Linux users, and on one Linux box I can't find a `Claude-3p` log at all.**

The file is called `main.log`, and its location depends on the operating system:

- macOS: `~/Library/Logs/Claude-3p/main.log`
- Windows: `%LOCALAPPDATA%\Claude-3p\logs\main.log`
- Linux: `~/.config/Claude-3p/logs/main.log`

Linux has an exception that may explain your missing file. Until the app is configured, it writes to `~/.config/Claude/logs/main.log`, without the `-3p` suffix. Check that path on a Linux device where Claude Desktop hasn't yet been configured for Claude for Government.